**A domain name can remain proven after a check finds no proof**

One check that misses the DNS TXT proof does not necessarily cost a domain name its proven state: proof established by an earlier check can carry on. For that reason, the `result` of a Compliance API `claude_directory_domain_checked` activity, read from `GET /v1/compliance/activities`, may not match the name's standing afterward. The standing after the check is given by `proven_after_check`, which is optional and holds a boolean or null.